In the Activity Feed, Inference hooks (Claude Enterprise only) leave four kinds of record: configuration changes, denials, circuit breaker trips, and requests that went ahead uninspected because no verdict could be obtained from the AI security server. The last kind appears only with **Enforce verdicts** on and **Mode** set to **Allow the request**. Each denial record includes identifiers, so you can join it to the corresponding record kept in your own system.